The build pipeline of a mobile fitness app drafts release notes with the `ant` command-line tool. The pipeline already exports `GOOGLE_CLOUD_PROJECT`, so its maintainer expected the calls to go through Google Cloud. They don't.

`GOOGLE_CLOUD_PROJECT` alone doesn't make `ant` use Claude Models on Google Cloud (Anthropic managed), the Anthropic-operated Claude API reached through a Google Cloud project. What switches `ant` to this platform is setting the project, the workspace ID or the location, by variable or by flag. The platform's own variables are `ANTHROPIC_GOOGLE_CLOUD_PROJECT`, `ANTHROPIC_GOOGLE_CLOUD_WORKSPACE_ID` and `ANTHROPIC_GOOGLE_CLOUD_LOCATION`; the flags include `--google-cloud-project` and `--google-cloud-workspace-id`.

Running the latest `ant` (1.43.0 or later), the maintainer adds:

```bash
export ANTHROPIC_GOOGLE_CLOUD_PROJECT=fitness-ci
export ANTHROPIC_GOOGLE_CLOUD_WORKSPACE_ID=wrkspc_...
```

Setting either variable is enough to select the platform.